The Claude Platform use-case guides teach developers how to build common use cases with Claude, and each is an in-depth production guide. There are five. Commerce agent covers shopping and merchant agents built from an open-source blueprint. Legal summarization covers summarizing legal documents. Content moderation covers content filtering and general moderation. Customer support agent covers context-aware support chatbots. Ticket routing covers classifying and routing support tickets at scale.